**PersistentVolumeClaim at `/data` for durable sessions**

A PersistentVolumeClaim (PVC) mounted at `/data` is the first of two options that the Claude Agent SDK Kubernetes hosting cookbook gives for durable sessions. The claim replaces the pod's local disk, and the gateway reattaches the same PVC when a session returns. Its advantage is that `server.py`, which writes transcripts to `/data`, works as-is. Its cost is that each session becomes coupled to a volume in one zone.